After your organization is approved to offer Enterprise Frontier Safeguards (EFS) to end customers, your Anthropic account team sends what you need to build the buckets: a Terraform module. For this beta feature on Claude models on Google Cloud (Google managed), the command `mkdir module && tar -xf download.tar -C module` creates a `module` folder and extracts the archive into it. The extracted files should then be checked, and the instructions for that are in `module/cms-setup/README.md`.